Someone who wants Claude to build a discounted cash flow (DCF) valuation, a leveraged buyout (LBO) model, a 3-statement model or a set of comparable company analyses (comps) live in Excel can find a plugin made for that work in the Claude marketplace. The plugin is called Model Builder, and its listing is at claude.com/marketplace/plugins/model-builder, where an "Add to Claude" link is offered.